Analyzing and flagging email domains, running Early Data Assessment, producing reports, and searching either ad hoc or through saved searches are all eDiscovery tasks Claude can reach through one marketplace listing. The same set of tools browses, manages and deletes Data Hub files, and it lists projects, creates them and returns project overviews. These capabilities come from the Epiq Discover tools for Claude.